An organization running Claude models older than Claude 4.7 on Amazon Bedrock should leave its API version as it is, while Bedrock workloads on Claude 4.7 and later models can move up. No such model condition was stated for Microsoft Foundry, Claude Platform on AWS, the Claude API itself, or either form of Claude Models on Google Cloud (Anthropic managed and Google managed). The version released under these terms was Claude API version `2026-10-21`.